**Zoom Meeting SDK Web error 6603**

Error 6603, named BLOCKED_BY_HOST_ADMIN, belongs to the system errors (6000 and above) of the Zoom Meeting SDK for Web. It tells the developer that the admin on the meeting host's side has blocked the app's SDK Key. The Zoom plugin's error-code reference, in Anthropic's knowledge-work-plugins repository, gives a single solution: get in touch with the host's admin and ask them to whitelist the key.